Marisol manages operations for a furniture wholesaler. Her week is full of repeated steps that move information from one business application to another, and she wants to find something in Claude's catalog that would let Claude reach those applications and let her turn the repeated steps into automated sequences.

One entry that fits is Tray.ai, a plugin listed in the Claude marketplace on claude.com. Its tagline reads "Automate 700+ apps & workflows with governance". The listing describes two jobs: Tray.ai connects Claude to a user's applications, and it lets the user build and automate workflows. Those match the two halves of Marisol's goal, access to her applications and automation of the work between them. She can find the listing at claude.com/marketplace/plugins/tray-ai, where an "Add to Claude" link opens in a new tab.